**An extra duty when your program starts the worker**

Perhaps you wrote a program that spawns the worker for each Claude Managed Agents session on your self-hosted environment (beta). Preparing the host correctly is not enough for memory stores in that arrangement. The launching program also has to hand one item along to the worker process, which is the component that downloads stores and syncs the agent's changes. If that handoff is missing, a requirement for self-hosted memory is unmet. The item to pass is the work item's secret.